`quickdesign spy add` registers a new brand in QuickDesign's Spy Brands competitor ad library, and a single call does three jobs. QuickDesign's BFF, the backend service that the CLI talks to, inserts the brand's row, has an LLM assign it a category, and starts an initial scrape of Meta Ad Library. That first scrape takes about 10 seconds.

```bash
quickdesign spy add <facebook-input> --human
```